# How to implement the MCP Skills extension for Claude

These steps make an MCP server give Claude skills through the MCP Skills extension, `io.modelcontextprotocol/skills`.

**1. Serve the right revision.** Serve MCP revision 2026-07-28 over Streamable HTTP. For Claude Code, stdio also works. Keep answering `initialize` for any earlier revisions that the server already serves.

**2. Declare the extension.** Add these members to the `server/discover` response, alongside its other members:

```json
{
  "supportedVersions": ["2026-07-28"],
  "capabilities": {
    "resources": {},
    "extensions": { "io.modelcontextprotocol/skills": {} }
  }
}
```

**3. Answer three methods.**

| Method | What the result holds |
|---|---|
| `skills/list` | one entry per skill, in `skills` |
| `skills/get` | the current entry for `params.uri`, in `skill` |
| `resources/read` | one `contents` item with the requested `uri` and either `text` or `blob` |

For a connector, every load of a skill needs the `skills/get` call.

**4. Add the common members.** All three results must carry `resultType: "complete"`, an integer `ttlMs`, and a `cacheScope` of `"public"` or `"private"`.

**5. Don't wait for the client to name the extension.** Declare it and answer the three methods even when the request's client capabilities leave it out. Claude Code names the extension on `skills/list` and `skills/get` from v2.1.332 onward.

**6. Handle `resources/list`.** Claude Code calls this method too, and an empty list satisfies it.